Computer use code has one identifier to swap on its way from Claude Haiku 4.5 to Claude Haiku 5.5, and skipping the swap breaks the request. Claude Haiku 5.5 returns an error for `computer_20250124`. On Amazon Bedrock, `computer_20251124` also works as a substitute, but that extra choice is specific to Bedrock. The standard replacement to write in place of the old version is `computer_toolset_20260801`.